**Who actually ran the survey behind The 2026 State of AI Agents Report, and how big was it?**

Anthropic ran it in partnership with Material, a research firm. In late 2025 the two organizations surveyed over 500 technical leaders in the United States, drawn from companies of different sizes and from different industries. The aim was to understand how organizations were adopting AI agents at that time and what they planned to do next, including where they saw opportunity in 2026. So the figures in The 2026 State of AI Agents Report describe a US sample of technical leaders, collected before the year named in the title began.